**First week with the Claude API. People keep mentioning "effort". What does it do, and what do I actually type?**

Effort controls how many tokens Claude spends on a response. You set it per request with the `effort` key, which sits inside `output_config` on `client.messages.create`. In the Python SDK:

```python
client = anthropic.Anthropic()

response = client.messages.create(
    model="claude-opus-5-6",
    max_tokens=16000,
    output_config={"effort": "medium"},
    messages=[{"role": "user", "content": "Explain database indexes to a new hire."}],
)
```

The value is a level name: `low`, `medium`, `high`, `xhigh` or `max`. Not every model offers every level, and each model is calibrated differently, so try a few levels on your own prompts before settling on one.